**Stopping a repository from relaxing Claude Code's Bash sandbox**

A repository's `.claude/settings.json` and `.claude/settings.local.json` files can carry entries that loosen Bash sandboxing, and Claude Code v2.1.285 or later can be made to ignore some of them. First, turn `sandbox.enabled` on in managed settings. Then make one of two changes. One is a `false` value for `sandbox.allowUnsandboxedCommands`, which may also come from the `--settings` flag as long as managed settings do not set it to `true`. The other is a `true` value for `sandbox.network.allowManagedDomainsOnly`:

```json
{
  "sandbox": {
    "enabled": true,
    "network": { "allowManagedDomainsOnly": true }
  }
}
```